**Q: Why does the employment-legal cold-start interview care where I practice, and what are the options?**

Your practice setting feeds the escalation framing of every skill in the plugin, that is, the wording used when a matter should go to someone else. The cold-start-interview skill of the employment-legal plugin, in Anthropic's claude-for-legal repository, offers five answers: solo or small firm (no hierarchy), midsize or large firm, in-house, government/legal aid/clinic, or a practice that fits none of these.

The skill gives three illustrations of the effect. In-house users get "loop in GC," where GC is the general counsel. Solo and small-firm users get "call outside counsel." Clinic users get "route to supervising attorney."